**Q: My manager wants a full rewrite scheduled before we leave Claude Fable 5.1 for Claude Fable 5.2. Is that overkill?**

Probably, because the move is mostly drop-in for Messages API code. The API surface, always-on adaptive thinking, the restriction on forced tool choice and the data retention requirement match Claude Fable 5.1. Audit four breaking changes instead:

1. A failed prefix check, which catches edits to earlier turns, returns a 400 error.
2. Claude Fable 5.1 can't read thinking blocks from Claude Fable 5.2.
3. The earlier computer use tool, `computer_20251124`, returns a 400 error everywhere except Amazon Bedrock.
4. With the advisor tool (beta), a Claude Fable 5.2 executor, the model doing the main work, accepts only Claude Fable 5.2 or Claude Mythos 5.2 as its advisor.